During a design review, a site reliability lead named Tomasz asks one thing about the planned network of AI agents: which single piece, if it died, would stop everything? He wants that piece gone.

According to Anthropic's post "Multi-agent coordination patterns: Five approaches and when to use them" (April 10, 2026), a message bus, where agents publish and subscribe to events, still has a router. That router is a central component deciding where events go, and the post notes that a router failure halts everything. Shared state, where agents coordinate by reading and writing a persistent store themselves, is decentralized: if one agent stops, the others keep reading and writing. The post says that when eliminating single points of failure is a priority, shared state provides that more completely. Tomasz would therefore lean toward the shared store over the bus.